**Does it matter for thinking titles whether our Google Cloud setup is the Anthropic managed or Google managed kind? We may also add Foundry later.**

Availability is the same for both. Claude Models on Google Cloud (Anthropic managed) and Claude Models on Google Cloud (Google managed) each offer thinking titles in beta through the Messages API, with availability listed as "All models". Microsoft Foundry has the identical status, so adding it later keeps the feature available.

A thinking title is a short status line saying what Claude is working on, streamed while it thinks. To get titles, stream the request, set `thinking.display` to `"titles"`, and send the `thinking-display-titles-2026-12-01` beta header with each request. Leaving out the header makes `"titles"` return a 400 error.